**New to Claude Code. I opened `~/.claude` expecting a few config files and found lots of things I didn't create. Is that normal?**

Yes. The `~/.claude` directory in your home folder holds two kinds of content. One is the configuration you author and edit, such as `CLAUDE.md`, `settings.json`, rules, skills, and subagents, which applies to you in every project on the machine.

The other is application data that Claude Code writes as you work: transcripts, prompt history, file snapshots, caches, and logs. Keep that second group in mind if you copy or share the directory, since it contains more than settings.